**Async tools request works from my personal org and fails from my company's org with a HIPAA message. Which parameter am I missing?**

None. The 400 error `not available for HIPAA-configured organizations` comes from the organization's setup: async tools aren't available to an organization that has HIPAA readiness enabled. On the Messages API, a request uses async tools when it includes the wait tool, a running result, or a late result.

For that organization, rework the request so it uses none of them. Turn each async call into an ordinary call with a single final result: let the call end, put the output Claude should keep in place of its first result, and remove its late results. Also take the wait tool out of `tools`, which invalidates the prompt cache from the start.